One helper function in a greenhouse-monitoring service builds the opening events for two paths: the recurring morning check and the "check now" button. The morning check works, while the button's request is rejected with the very same list. Both paths use Claude Managed Agents (beta), and both have a field named `initial_events`, but the two fields do not accept the same event types. The recurring path is a scheduled deployment, whose `initial_events` accept `system.message`. The button creates a session directly, and a session's `initial_events` accept only `user.message` and `user.define_outcome`.

The helper's `system.message` entry is the cause. Validation on session creation is all-or-nothing, so that one event fails the request and no session is created. The developer gives the helper a flag that leaves out `system.message` when the list is meant for session creation.